"Can't it just go on the card that pays for my subscription?" asks a ceramicist whose glaze-recipe assistant has used up the Claude API credits from his Claude Max plan, a week before a craft fair. It can't: API usage in a Claude Console organization linked to a Max, Ultra, or Team plan is never charged to the Claude plan. With no credits left, requests stop until the next monthly credits arrive.

He doesn't have to wait that long. On the Console's Billing page, `platform.claude.com/spending/billing`, he can purchase credits or turn on auto-reload. Auto-reload adds credits to the purchased balance and looks only at that balance, reloading when it reaches his chosen threshold even if included credits remain. Included credits are still spent before purchased ones.